**Verified Ultra accounts and the five-hour limit**

Verified Ultra accounts on Claude don't have a five-hour usage limit. That limit, also called the session limit, normally controls how much a paid subscriber can use Claude in a five-hour period that starts with the first message. The exemption is tied to Ultra accounts that are verified, and it concerns the five-hour limit specifically, which is a different thing from Claude's weekly limits.